To have Claude carry out "Organize my Downloads folder by file type and date," a user grants it access to that folder in Claude Desktop and keeps the app open. Claude can then read what is there, rearrange it, and add new files. Before a permanent deletion in such a connected folder, the default is for Claude to ask first. Two cases fall outside this safeguard: files that a task keeps for itself, whether stored locally or in the cloud, and computer use, where Claude navigates the screen directly.